`http://127.0.0.1/callback` is the redirect URI that the browser fallback (`browserFallback`, Claude Desktop 19.28495.1 or later) needs for gateway and Amazon Bedrock sign-in in Claude Desktop on 3P. Register it under **Mobile and desktop applications** in the Entra ID app registration, together with the broker's redirect URIs for the platforms you deploy. Once it's registered, Entra ID accepts a browser sign-in for that registration on any device, so leave the fallback off if you rely on brokered sign-in alone.

```
ms-appx-web://Microsoft.AAD.BrokerPlugin/APPLICATION_CLIENT_ID
msauth.com.anthropic.claudefordesktop://auth
http://127.0.0.1/callback
```

The first line is for Windows, with the registration's Application (client) ID substituted, and the second is for macOS.